After months of entering contract dates, a paralegal at a veterinary clinic chain hears that the team's legal plugin is due for an update. She worries that the update will wipe out her list and wants to know where the file actually sits.

In the commercial-legal plugin from Anthropic's claude-for-legal GitHub repository, the renewal-tracker skill reads its renewal register, the YAML file of contracts and their deadlines, from this path:

```
~/.claude/plugins/config/claude-for-legal/commercial-legal/renewal-register.yaml
```

That location is the config directory, and the register is kept there because the config directory survives plugin updates. Her entries stay in place when the plugin changes. Reading this file is the skill's first instruction, so every report on upcoming or missed cancel-by deadlines starts from it.